# Review of a draft team FAQ for Claude Tag

A teammate drafted Slack FAQ entries about Claude Tag, the Claude app mentioned as `@Claude`. Each draft line is followed by the reviewer's correction. "Admin" means whoever manages the organization's Claude account at claude.ai.

> Draft: "If Claude can't open a link, it can't tell you anything about that page."

Incorrect. Web search runs on Anthropic's servers, requires no setup, and brings back content from matching pages. Claude can often answer from that content without opening the link.

> Draft: "Blocked website? Keep pasting the URL."

Replace this with the real steps. When Claude says a website isn't allowed, the request was blocked, or it lacks internet access, send the admin the link you tried and ask Claude to search for the page while you wait. Retry after the admin allows the website, and start a fresh thread if the block persists.

> Draft: "If Claude says it needs Claude Opus 5 for your personal connectors, move your thread to that model."

The thread's model isn't the problem. Personal connectors, the ones on your own claude.ai account, depend on an organization setting here. Ask the admin to turn Claude Opus 5 back on for the organization, then ask Claude again in the thread, which keeps running on the model it already used.

> Draft: "After a limit is raised, start over in a new thread."

There's no need to start over. Once a Claude Tag spend limit or an extra usage limit is raised, or the usage period resets, mention Claude in the same thread to retry.